**How many tools in the HighQ Claude plugin, and which handle files and search?**

The HighQ plugin for Claude lists 18 tools. Four of them deal with files and folders:

- `get_file_metadata`
- `get_file_text`
- `list_files`
- `list_folders`

Alongside these are `list_favourites`, spelled the British way, and `search_content`, a search tool. The remaining twelve cover iSheets, sites, users and system audit events. The plugin as a whole gives read-only access to HighQ matter data, so none of the file tools writes anything back to HighQ.